**Our IT contractor offered to handle the Anthropic application from our vendor's link using his own email address. Any problem with that?**

Yes, if that address isn't on your company's domain. Whoever applies for zero data retention or Enterprise Frontier Safeguards (EFS, in beta) from a vendor's link has to sign in with a work email address on the company's domain. That person also needs the Organization Admin role in your company's organization on the Claude API, plus the same role in each organization already linked to it in the Verification Portal, Anthropic's site for applying to programs. An individual account can't apply at all. The domain rule also applies to the security contact you name, who must be reachable 24/7.